**Letting a service principal reach Foundry deployments**

Permission comes first: assign the service principal an Azure role, on the Microsoft Foundry resource, that allows calls to its model deployments. Then describe the principal in the environment of your self-hosted Claude Managed Agents server with `AZURE_CLIENT_ID`, `AZURE_CLIENT_SECRET`, and `AZURE_TENANT_ID`, and keep `ANTHROPIC_FOUNDRY_API_KEY` unset. A managed identity or a workload identity on Azure Kubernetes Service can fill the same place under the same role requirement. All three are forms of Microsoft Entra ID authentication.